**Following one tool call from grant to result**

An agent in a self-hosted Claude Managed Agents deployment is about to use a shipping tool on an MCP server. It first needs an access token, and the route to one is a workload authorization grant: the deployment signs the grant and trades it at an OAuth authorization server. Beforehand, that server's administrator set up trust in the deployment, and the MCP server's owner set up metadata and token checks.

**The exchange.** The grant is a JWT, sent under the JWT bearer grant type of RFC 7523. Two parameters travel with it. `resource` names the shipping MCP server, and `scope` says what is requested. If `scope` is missing, the authorization server checks whether the agent can have its default scope.

**The token.** After the checks pass, the authorization server issues a short-lived bearer token and no refresh token. Only the shipping server accepts the token's audience.

**The gate.** Before doing anything, the MCP server verifies or introspects the token and looks at its issuer, expiry, scope, and audience. A missing or invalid token gets `401`. A token that lacks the needed scope gets `403`.

**The tool.** Once the tool has started, those statuses are off limits. Suppose the label has been booked and a later step fails. The server reports a tool error, because otherwise the deployment can send the request again and book a second label.

**The result.** Whatever the tool returns contains no token, and the same holds for the tool's description.